Keyword rules have piled up in a science museum's membership system. Whenever a certain kind of ticket gets the wrong label from `claude-haiku-5-5` on the Claude API, the developer adds another override that runs after the call, and there are now fifteen of them.

For edge cases that a team can anticipate, the approach to consider is at the prompt level: give Claude explicit instructions or examples showing how each case should be handled. Three common cases have matching prompt additions. Indirect requests call for real customer examples paired with the underlying intent. Upset customers call for directions on when sentiment should be prioritized. Messages with several issues call for a clear prioritization of intents.

The museum might also have edge cases of its own, such as a gift membership bought for a relative. One instruction or labeled example in the classification prompt can describe that case.